**Q: Python SDK, Claude API. How do I print the Skills Anthropic maintains?**

Use the Skills API's list call and pass `source="anthropic"` to get the Anthropic-managed Agent Skills, the pre-built packages of expertise that Claude can use for work such as document creation. The entries are in the `data` attribute of the result, and each one has an `id` and a `display_name`. With `client` already set up as your Python SDK client:

```python
skills = client.skills.list(source="anthropic")

for skill in skills.data:
    print(f"{skill.id}: {skill.display_name}")
```

Four Skills appear in the output: `pptx` (PowerPoint), `xlsx` (Excel), `docx` (Word), and `pdf` (PDF).